A passenger complains that a ferry timetable assistant gave a strange total for a four-leg journey. The developer stored only the final sentence and can't tell what Claude calculated to reach it.

When the code execution tool is in a Messages API request, the working is part of the response. The content holds `server_tool_use` blocks, each recording a command Claude ran, interleaved with the tool result blocks for those commands. Claude's text comes after them. The Python SDK can print all of it:

```python
import anthropic

client = anthropic.Anthropic()

response = client.messages.create(
    model="claude-opus-5-6",
    max_tokens=4096,
    messages=[{
        "role": "user",
        "content": "Run code to total legs of 47, 95, 38 and 112 minutes plus three 25-minute waits.",
    }],
    tools=[{"type": "code_execution_20250825", "name": "code_execution"}],
)

print(response.to_json())
```

Reading each command next to its result shows the developer where the total came from.